**Q: I'm a regular member on my company's Claude Enterprise plan and I'm moving to a group that doesn't use it. How do I get my account taken out?**

Ask one of your organization's Owners. On Claude Team and Enterprise plans, a member who doesn't hold the Owner role needs to contact an organization Owner to have their account removed.

Be clear with the Owner about what you want, because removal and deletion are different things. Being removed from the organization leaves your account and data in place. If you also want them permanently deleted, an Owner or the Primary Owner has to request that from Anthropic Support, and a deletion can't be reversed afterward.